**Q: Does Anthropic ever check whether companies serving minors follow its safeguards, or is it an honor system?**

Anthropic does check. It periodically audits organizations for compliance with the safeguards it sets out for those that let minors directly interact with products incorporating its API(s). Those safeguards cover additional technical measures, regulatory compliance, and disclosing that users are interacting with an AI system. If an organization has a high violation rate and has not implemented the safety recommendations, Anthropic may ask it to implement them. Failing to do so when asked, or continuing to have a high violation rate, may lead to suspension or termination of the account.